**A one-page ranking of the last 24 hours of Sentry issues**

A team that wants the past 24 hours of Sentry issues ranked on a schedule, with root causes and remediation guidance where Seer can supply them, can get that as a single page. The page is `TRIAGE_REPORT.md`, and it lands in the session directory `/mnt/session/outputs/`. Its data comes through Sentry's hosted MCP server, and Seer is consulted only when it is available. The agent that produces it is the Sentry triage quickstart, a scheduled Claude Managed Agent found at `managed-agents/sentry` in anthropics/claude-quickstarts.